While prototyping a document-review assistant, Greta concludes that sending files would be easier if Model Context Protocol (MCP) connections worked differently. She writes up an idea for altering how sessions are kept and how messages travel, and plans to pitch it to the people working on user-supplied files.

The MCP File Uploads Working Group is the wrong venue for that pitch. Changes to the MCP transport layer or session model are out of scope for the group. Its task is a minimal, schema-level mechanism for declaring file inputs, plus the wire format for delivering them, anchored on the draft proposal SEP-2356. If Greta recasts her idea in terms of input descriptors, content encoding or host-side handling, it falls within scope. Expanding the group's scope would require Core Maintainer approval.